The `inference_geo` parameter has no rate limit pool per value on the Claude API. A request sent with `inference_geo: "us"` and one sent with `inference_geo: "global"` use up the same limits, and this sharing holds for all of the parameter's values. Java and PHP SDK users write it as `inferenceGeo`, while C# and Go SDK users write `InferenceGeo`.